A global community in which building software is fun and accessible was the aim behind a Claude-powered platform for creating web apps. Its intended users include people who want to experiment, create for fun, learn, or apply the skills to business. For all of them, Co-Founder & CEO Peter Szalontay called his company's product, Lazy AI, "the perfect playground."